**`session.error` events in S3-backed sessions on Amazon Bedrock**

`session.error` is the event type that reports certain failures in a Claude Managed Agents session on Amazon Bedrock that has an `s3_mount` or `s3_object` resource. In such a session, it reports a mount or copy that failed, or a `working_directory` that cannot be created. Those are not the only possibilities, because `session.error` events can report other causes as well. This applies to the beta API.